**Four mistaken beliefs about MCP tunnel networking in Claude Enterprise**

**"Inspecting everything carries no added exposure."** A forward proxy that inspects all of the tunnel stack's TLS connections gains real access. Both the connect token and the setup token become readable to it, and it is able to issue its own requests to the organization's MCP servers.

**"An exemption from inspection has to cover the whole network."** Exempting the tunnel client means excluding two hostnames from interception: `elm.relay.anthropic.com` and `maple.relay.anthropic.com`. The exemption should apply only to the egress addresses of the tunnel stack. With that scope, other machines remain covered by inspection and by Tenant Restrictions, Claude's network-level access control.

**"Ranges labeled inbound belong in an inbound rule."** On a network that filters by IP address, the ranges that Anthropic's IP addresses page lists as inbound are the destinations. The rule for the stack's connections to Anthropic allows outbound TCP 443 to those ranges.

**"Editing the Claude IP allowlist affects a live tunnel at once."** For organizations that have a Claude IP allowlist, Anthropic checks the egress address at two moments: when the setup component runs and when a tunnel client connects. A tunnel client with an open connection is unaffected until it next connects, and that happens within 24 hours.